**Prefills, beta headers, and `output_format` when leaving Claude Sonnet 4.5, Sonnet 4, or Haiku 4.5**

Assistant prefills return errors on Claude Sonnet 5.6, so Messages API code from Claude Sonnet 4.5, Claude Sonnet 4, or Claude Haiku 4.5 must replace them. Code from these three models should also check how it parses tool input and remove beta headers that Claude Sonnet 5.6 doesn't need, such as `context-1m-2025-08-07` and `interleaved-thinking-2025-05-14`. The `output_format` parameter has to be replaced too, a step that applies to Claude Sonnet 4.5 and Claude Haiku 4.5 only.